A developer ships an internal assistant built on the Agent SDK, with a button that reloads skills in the middle of a session. At a branch office with a weak connection, users press it, wait about half a minute, and find that only some skills came through.

That half minute is a timeout in Claude Code. When an app built on the Agent SDK reloads skills mid-session, a skills resync runs, and `CLAUDE_CODE_SYNC_SKILLS_INSTALL_TIMEOUT_MS` limits it in milliseconds, with a default of 30000. Once the limit is exceeded, the reload continues with whichever skills have arrived, and the remaining downloads finish in the background. To let the reload wait a full minute, she sets the value under `env` in a `settings.json` file:

```json
{
  "env": {
    "CLAUDE_CODE_SYNC_SKILLS_INSTALL_TIMEOUT_MS": "60000"
  }
}
```